Priya runs IT at a logistics company, and she wants a finance colleague, Tom, to cap what each department spends on Claude without letting him reshuffle who sits in which team. The company is on a Claude Enterprise plan, which is where groups and group spend limits are available, and two separate permissions cover the two jobs.

Organizing members into groups happens in Organization settings > Groups. Owners, Primary Owners, and custom roles with the Identity & Access permission set to "Can manage" can work there. Group spend limits are managed in Organization settings > Usage, which is open to Owners, Primary Owners, and custom roles with the Billing permission set to "Can manage." Priya therefore gives Tom a custom role with Billing set to "Can manage" and keeps Identity & Access management with her own team.